Knowing that Claude Opus 5.6 costs $4 per million input tokens and $20 per million output tokens gives a developer only the base rates. Batch discounts and prompt caching rates are further parts of Claude pricing, and cache read prices vary from model to model. The complete picture, with those items included, is on Anthropic's Pricing page at platform.claude.com/docs/en/about-claude/pricing.